**Q: Can any participant end the meeting from my embedded Zoom page, the same way they can leave it?**

No. The Zoom Meeting SDK Web Client View separates leaving from ending. `ZoomMtg.leaveMeeting({})` leaves the meeting, while `ZoomMtg.endMeeting({})` ends it and is host only, as the Client View skill of the Zoom plugin for Claude (in Anthropic's knowledge-work-plugins repository) marks it. Both are called with an empty object. The third meeting control in that group is `ZoomMtg.lockMeeting`, which locks the meeting when passed `lock: true`.

```javascript
// Leave meeting
ZoomMtg.leaveMeeting({});

// End meeting (host only)
ZoomMtg.endMeeting({});

// Lock meeting
ZoomMtg.lockMeeting({ lock: true });
```